The `availableModels` allowlist, part of Claude Code server-managed settings, has limited reach in Claude Tag (Claude in Slack). On the Team plan, Claude Tag doesn't apply it. On the Enterprise plan, Claude Tag applies it in only some organizations. Whether or not the allowlist applies, Claude Tag offers only the models it supports, so a model included in the allowlist can still be absent in Slack.